# Questions and answers: the advisor roster entry in Claude Managed Agents

An advisor is a more capable model that an agent's working model can consult in the middle of a turn. It is part of the Claude Managed Agents beta (`managed-agents-2026-04-01`). The *roster* is the `multiagent.agents` list in an agent's definition.

**Where is the advisor declared?**
It goes in the roster, next to any specialist agents, as an entry with a type and a model:

```python
multiagent={
    "type": "coordinator",
    "agents": [
        {"type": "advisor", "model": "claude-opus-5-5"},
    ],
}
```

**Should I create the advisor as its own agent first, or add it to `tools`?**
Neither step applies. The advisor is not a separately created agent and not a tool definition. The roster entry is the declaration.

**Then how does the working model call it?**
The platform turns the entry into an `advisor` tool on the primary thread at runtime. That tool takes no input, since the advisor reads the entire conversation up to the call in place of a query from the working model.

**Must the roster include specialists too?**
No. The roster shown above, with the advisor alone, is valid. An agent defined that way can ask for advice but spawns no subagents.

**Can I list two advisors, for example one per topic?**
A roster holds at most one advisor entry, and the server checks this when the agent is saved.

**Does the advisor have a name?**
The entry occupies the name `anthropic.advisor` in the roster. A specialist cannot use that name, a rule that the server likewise enforces at save time.